**I've collected a handful of example requests for my Claude skill. How do I work out what files should go in it?**

That is Step 2, "Planning the Reusable Skill Contents," of the skill-creator guide in the plugin-dev plugin (anthropics/claude-plugins-official). Take each concrete example and analyze it in two passes. First, consider how to execute the example from scratch. Second, identify which scripts, references and assets would be helpful when executing that workflow repeatedly.

Scripts are executable code, references are documentation loaded into context as needed, and assets are files used in the output Claude produces. Going through every example this way yields a list of the reusable resources to include in the skill.